Which manufacturing skills go back to raw exports when a joined dataset already exists? In Anthropic's claude-for-manufacturing plugin the number is three: `root-cause-capa`, `ncr-writeup` and `daily-production-report`. They read a raw export in addition to the joined file, by design. The general rule is that data-dependent skills take their data from the joined file instead of the raw sources. That file is the consolidated dataset, produced by `data-consolidate` and described in the contract `consolidated-dataset.md`.